**Q: Newbie question. I've been typing to Claude for a while about a project, and now I need to go cook dinner. If I flip to voice, does it forget everything we discussed?**

It remembers. Text and voice mode can share a single Claude conversation, and the earlier context comes along each time you switch, so nothing is lost. Your situation is one of the common uses: begin by typing, then carry on hands-free.

The reverse direction helps as well. Suppose you're talking with Claude and need to give it something exact, like a URL or a piece of code. You can go back to the keyboard partway through, type it in, and then return to voice in that same conversation.